**Browser detection in the Anthropic TypeScript SDK client**

Browser usage detection was a client feature of version 0.6.0 of the Anthropic TypeScript SDK (anthropic-sdk-typescript), released on 2023-08-12. With that release, the client detected when it was being used in a browser. Detection was a separate change from support: client support for browser usage was added about a year afterwards, in version 0.27.0 on 2024-08-21.